**Porting a Python Claude Tag audit to Java and C#. Does `include_inherited` keep its name?**

The spelling changes by SDK. The Claude Tag API parameter is `include_inherited`, which is how Python writes it. Java and PHP use `includeInherited`, and C# and Go use `IncludeInherited`.

Its meaning is the same in each language. Set it to `true` when you read a Slack channel, and the response holds the settings that actually apply there, combined from the channel, its workspace, and your Slack defaults (the organization-wide values set in claude.ai). An organization-wide audit sets the same flag on List Slack Workspaces and List Slack Channels. The Claude Tag API is a beta for Claude Enterprise organizations only.